**`wrkspc_`: the workspace ID for Claude Models on Google Cloud (Anthropic managed)**

`wrkspc_` is the prefix of the Anthropic workspace ID used to configure Claude Models on Google Cloud (Anthropic managed). The ID is listed in the Claude Console under Settings > Workspaces. Developers who can't open the Console have to ask someone who can. Once obtained, the value goes into an environment variable:

```bash
export ANTHROPIC_GOOGLE_CLOUD_WORKSPACE_ID="wrkspc_..."
```